**Planning note: a second cluster with a registry mirror**

*Context.* A team is deploying the Claude Enterprise MCP tunnel stack to an additional Kubernetes cluster. Its firewall filters by hostname and supports wildcards, it operates a registry mirror, and its organization has a Claude IP allowlist.

*Install and upgrade traffic.* Helm and the cluster nodes will use the mirror over TCP 443. For Helm, cluster nodes, and Docker, the permitted destination is either `us-docker.pkg.dev` or your own mirror. Verification is a separate entry: cosign, which runs before an install or upgrade, needs TCP 443 to `us-docker.pkg.dev` and `tuf-repo-cdn.sigstore.dev`.

*Relay traffic.* The team could list the tunnel client's two hostnames, `elm.relay.anthropic.com` and `maple.relay.anthropic.com`, and rely on the notice that Anthropic gives before adding a hostname. It chooses `*.relay.anthropic.com` instead, so that an added hostname requires no firewall change. The other hostnames that the deployment uses are still allowed by name.

*Traffic to MCP servers.* At runtime the stack's proxy, `mcp-proxy`, connects to the team's MCP servers. The team takes the ports and protocols for these rules from its configured routes.

*Allowlist.* The Claude IP allowlist governs the tunnel's connect tokens and setup tokens, and each cluster, host, or forward proxy needs its egress address on it. An Owner or Primary Owner will add the new cluster's address before deployment. Without it, setup fails with 403 or the tunnel client logs `HTTP 403 Forbidden`.